**Where `"resumption": {"type": "enabled"}` goes in a batch**

`"resumption": {"type": "enabled"}` turns on Resumable Messages (beta) for one request in the Claude Message Batches API. It belongs in that request's `params`, and each request that might need resuming carries its own copy:

```json
"params": {
  "model": "claude-opus-5-6",
  "max_tokens": 32768,
  "resumption": { "type": "enabled" }
}
```

The fragment leaves out `messages`. The call that creates the batch also needs the `resumption-2026-10-08` beta header, and so does every later batch. SDK users create these batches through the beta batch methods.